**We'd like our own code to handle tool permission decisions in a Python Agent SDK app. Is there a hook for that, and what does it receive?**

Use the `PermissionRequest` hook event, which lets hooks handle permission decisions programmatically. The callback's input is a `PermissionRequestHookInput`, which extends `BaseHookInput` (the fields shared by all hook inputs):

```python
class PermissionRequestHookInput(BaseHookInput):
    hook_event_name: Literal["PermissionRequest"]
    tool_name: str
    tool_input: dict[str, Any]
    permission_suggestions: NotRequired[list[Any]]
    agent_id: NotRequired[str]
    agent_type: NotRequired[str]
```

`tool_name` names the tool requesting permission, and `tool_input` holds its input parameters. The optional `permission_suggestions` list contains suggested permission updates from the CLI. `agent_id` and `agent_type` are optional too: they identify the subagent and are present when the hook fires inside one.